**Q: A teammate warned me that Claude Code's setup hangs forever on "Checking connectivity..." if your proxy URL starts with `https://`. Is that still true?**

That describes versions before v2.1.222. In those releases, the first-run connectivity check, which runs before sign-in, used a different proxy transport from API requests and had no timeout. Behind a proxy URL with the `https://` scheme, it could stall on `Checking connectivity...` indefinitely and then fail, even though API requests through that same proxy succeeded.

From v2.1.222 on, Claude Code sends the check through the same proxy configuration as API requests and limits each probe to 10 seconds. If you hit the indefinite stall behind such a proxy, check whether your Claude Code version predates v2.1.222.